**Q: I generated an environment key in the Claude Console, but I can't find any activity type with "key" and "environment" in its name. Is it logged?**

A: Yes, under a different word. What the Claude Console calls an environment key is an environment access token in the Compliance API. Generating one is recorded as `environment_token_minted`, and revoking one as `environment_token_revoked`. Changes to the environments themselves have four types of their own in `GET /v1/compliance/activities`: `environment_created`, `environment_updated`, `environment_archived` and `environment_deleted`. Archiving and deleting are separate events. This request finds the key you generated:

```
GET /v1/compliance/activities?activity_types[]=environment_token_minted
```